**Q: I got Claude Code metrics printing in my terminal with the console exporter. That should be enough to work out our ROI, shouldn't it?**

No, at least not according to Kashyap Coimbatore Murali's Claude Code ROI guide in the anthropics/claude-code-monitoring-guide repository. The guide treats the console exporter (`OTEL_METRICS_EXPORTER=console`) purely as a debugging tool: it proves that telemetry is flowing. For actual ROI measurement, the author says you need Prometheus, because Prometheus supplies dashboards, historical data and executive-ready visualizations. The next step the guide takes after the console check is to start a Prometheus setup with Docker Compose and switch Claude Code's exporter from `console` to `otlp` so the metrics end up there.